The cloud architect at an insurance company has been told to plan the firm's first AI agents. Everything her team runs is on AWS, and she has two decisions ahead: how the agents get built and where the model gets deployed. She asks what Anthropic has added for AWS customers.

Anthropic's announcement "New ways to build with Claude on AWS" names two offerings. One is Claude Managed Agents for Amazon Bedrock, and the other is Claude via AWS AI Factories. According to Anthropic, the two give customers more choice in how they build agents and where they deploy Claude, which are the same two decisions on her list. Her next step is to put both names, Claude Managed Agents for Amazon Bedrock and Claude via AWS AI Factories, among the options her team evaluates.